Tomasz maintains a data pipeline and opens every remote Claude Code task by pasting the same paragraph: install these packages, set these variables, and remember that the build talks to an outside service. He is tired of repeating himself.

That preparation belongs in a cloud environment. Every Claude Code cloud session runs inside one, and it can be configured in four ways. It can allow or deny network access, set environment variables for the session, store network secrets, and run a setup script before Claude starts working. Tomasz's package installs go into the setup script, his variables go into the environment variables setting, the outside service is covered by network access, and any API key for that service can be stored as a network secret, which keeps it outside the session. His opening message can then describe only the task.